Claude API version `2023-06-01` introduced a new format for streaming server-sent events (SSE), and in that format completions are incremental. Each piece carries only the new text rather than repeating what came before.

```
Incremental (2023-06-01): " Hello", " my", " name", " is", " Claude."
Cumulative (earlier):     " Hello", " Hello my", " Hello my name",
                          " Hello my name is", " Hello my name is Claude."
```